# Predict the outcome: three edits to an `ant` CLI profile

Each case below uses `ant`, the CLI for Claude Platform, and a profile (a named, stored sign-in) called `other-ws` that is signed in to workspace A. Decide what happens before you read the answer.

**Case 1.** You write the ID of workspace B into the profile and go straight back to work.

```bash
ant profile set workspace_id wrkspc_01... --profile other-ws
```

Whose resources does the profile see?

*Answer:* Workspace A's. The credentials that it holds were not rebound by the edit. Running `ant auth login --profile other-ws` issues a token for workspace B.

**Case 2.** You need to move the profile to another Claude Console organization, whose ID is in the shell variable `ORG_ID`.

```bash
ant profile set organization_id "$ORG_ID" --profile other-ws
ant auth login --profile other-ws
```

Is this a supported route?

*Answer:* Yes. Editing `organization_id` or `workspace_id` and then signing in again is how an existing profile changes organization or workspace. The alternative is to sign in under a new profile.

**Case 3.** A colleague proposes saving a favorite model on the profile with `ant profile set`. Is there a writable key for it?

*Answer:* No. The command writes six keys: `organization_id`, `workspace_id`, `scope`, `client_id`, `console_url` and `base_url`. A model is chosen on the request instead, as with `--model claude-opus-5-6` on `ant messages create`.